**What's the day-to-day method for tuning Claude API costs against an eval?**

*Our eval (the checks that score our Claude outputs) finally works. I have caching, shorter outputs and lower effort queued up and would love a routine.*

Treat it as a hillclimb. Make a single change, test it against the eval, then keep it or revert it, and only after that move to the next. Judge every step by cost per completed task and quality together. With your queue, prompt caching and output trimming come first as free wins that leave quality intact, and effort comes last as a tradeoff. An eval validates only the traffic class it covers, so a pass on the interactive path doesn't clear a nightly job.